The `wait` tool is one of two ways that Claude waits for a slow result when async tools are used on the Claude Messages API. Async tools let an application answer a call with `status: "running"` and send the outcome later. Claude may call `wait`, or it may simply end its turn, returning a `stop_reason` of `end_turn` with no tool call. The application's loop has to handle both. In particular, it keeps going after an ended turn as long as a call is still running.